A hospital's operations lead, Grace, has three recurring chores: finding more people for hard-to-fill roles, checking where approvals stand, and gathering figures about the workforce for monthly meetings. She would like to type what she needs in ordinary sentences and have the work happen in Workable, her recruiting and HR system, instead of only receiving advice about it.

The Workable plugin on the Claude marketplace addresses this. Its listing states that "the Workable MCP server turns natural language into real actions across your recruiting and HR operations." The MCP server is the piece that connects an AI assistant directly to Workable and supplies the tools it uses there. The listing names three example uses, sourcing talent, tracking approvals and pulling workforce insights, and these line up with Grace's three chores.